**Our admin's claude.ai is in another language. How do I work out which comment refusal he hit?**

Use timing together with meaning, since the Security posture page's two comment-related messages look alike and their wording or language can vary.

- "This control's attestation has a comment that this page no longer shows for your organization" appears only after **Attest** is clicked in the dialog box. The attestation shows nothing beforehand.
- "This attestation may have a comment that couldn't be loaded." is already visible on the attestation and in the dialog box, where **Attest** cannot be clicked.

Ask him whether he was able to click **Attest**, and have him translate the gist. The page can also refuse saves for other causes with other messages, so confirm that the text really concerns a comment.